No API call is needed to link a new Claude Platform workspace to a customer who keeps their own Amazon S3 or Google Cloud Storage bucket. Check the customer and the key carefully first, because nobody can later swap or remove the customer, and attaching a key can't be undone. Then open the Claude Console's Workspaces page and follow **Create workspace**. The selections are **Use this workspace exclusively for one of your customers**, **Enterprise Frontier Safeguards**, the customer's bucket in each of the two storage settings, and any encryption key registered for them.